**Can one agent mix policies? I'm picturing `auto` on two toolsets, with bash still gated by me.**

It can. In Claude Managed Agents (beta), each toolset entry has its own `default_config`, and `configs` overrides single tools. This Python call puts the agent toolset and a `github` MCP toolset on `auto`, where the server evaluates each call, and holds `bash` at `always_ask`, where each call waits for your approval:

```python
agent = client.beta.agents.create(
    name="Ops Agent",
    model="claude-opus-5-6",
    mcp_servers=[
        {"type": "url", "name": "github", "url": "https://mcp.example.com/github"},
    ],
    tools=[
        {
            "type": "agent_toolset_20260401",
            "default_config": {
                "permission_policy": {"type": "auto"},
            },
            "configs": [
                {"name": "bash", "permission_policy": {"type": "always_ask"}},
            ],
        },
        {
            "type": "mcp_toolset",
            "mcp_server_name": "github",
            "default_config": {
                "permission_policy": {"type": "auto"},
            },
        },
    ],
)
```

The `mcp_server_name` value must match the `name` of a server listed in `mcp_servers`, which here is `github`.